**Level 3 users: `IZoomVideoSDKUser`**

`IZoomVideoSDKUser` objects form Level 3 of the Zoom Video SDK for Linux hierarchy, as described in the singleton-hierarchy guide of the partner-built Zoom plugin (anthropics/knowledge-work-plugins). They are reached through the session: `getSessionInfo()->getMyself()` returns the current user, and `getSessionInfo()->getAllUsers()` returns an `IVideoSDKVector<IZoomVideoSDKUser*>*`. That vector is walked with `GetCount()` for its size and `GetItem(i)` for each user.

```cpp
IZoomVideoSDKUser* myself = video_sdk_obj->getSessionInfo()->getMyself();

IVideoSDKVector<IZoomVideoSDKUser*>* users = video_sdk_obj->getSessionInfo()->getAllUsers();

for (int i = 0; i < users->GetCount(); i++) {
    IZoomVideoSDKUser* user = users->GetItem(i);
    const char* name = user->getUserName();
}
```